While testing an operations assistant, Kenji sees instructions from a monitoring vendor's server tell the model to open a runbook held on his company's internal server. His app fetches any URI from whichever connected server has it.

The MCP Skills extension (`io.modelcontextprotocol/skills`) rules that out. It serves skills, meaning a `SKILL.md` file plus supporting files, from MCP servers. The host application MUST tag loaded content with its originating server and bind resource reads to that server using a host-assigned label. The host chooses that label, and the skill's reads go to the originating server.

Reading from another server is possible, but cross-server reads require explicit per-call approval naming both servers. Kenji should stop the runbook read and show a prompt naming the vendor's server and the internal one. A later cross-server read needs its own approval.